Usage analytics for Claude Cowork, announced on April 9, 2026, appear in two places: the admin dashboard and the Analytics API. The dashboard lets admins track Claude Cowork sessions and active users across various date ranges. The Analytics API goes deeper, reporting per-user Claude Cowork activity, skill and connector invocations, and DAU/WAU/MAU (daily, weekly and monthly active users) alongside the existing Chat and Claude Code figures.